**Q: Today's my start date for unified Claude, but the app looks the same. Where do I download the new version?**

There is nothing to download or install. Unified Claude, the Claude Enterprise experience that brings chat and Cowork together, needs no installation by employees. If you don't see it on your start date, refresh the Claude app. Confirm the date too, because admins can roll it out in stages, with a pilot group or team starting first and everyone else following later.

Unified Claude isn't yet available at all for organizations using zero data retention for Claude Code, the HIPAA-ready configuration, or customer-managed encryption keys.